**Our SIEM parser treats `org_external_key_updated` as a bare "something changed" signal. Does the Compliance API actually say what changed on the key config?**

It can. In the Compliance API activity feed (`GET /v1/compliance/activities`), `org_external_key_updated` has an optional `updates` array that describes the edit to the CMEK external key config. Every entry in that array has a `type` naming the field that changed: `"display_name"`, `"geo"`, `"provider_config"` or `"unspecified"`. Each entry also carries two strings, `previous_value` and `current_value`.

Your parser can loop over `updates`, read `type` to learn which field was touched, and log the old and new strings beside the activity's `external_key_id`. Since `updates` is optional, handle activities where the array is missing, and accept `"unspecified"` as a valid `type`.